Workload Identity Federation authenticates workloads to the Claude API with short-lived tokens, which limits the harm that a leak can cause. It is not a complete security solution by itself. Federated authentication is only as strong as the upstream identity provider that signs the workload's JWT. For defense in depth, pair federation with the controls that the provider already supports: workload identity binding, conditional access and audit logging.